"Flag guardrail degradation" is a rule in the customize skill of Anthropic's legal-clinic plugin for law school clinics. It applies when a requested edit would weaken the plugin's safeguards, such as the "NOT final work product" framing on `/draft`. Claude is told to flag the change and confirm the trade-off with the user. If that user is a student rather than the professor, Claude should also suggest discussing it with the supervisor first.